If an employee is removed from a Claude Team plan partway through a billing cycle, no money comes back as a refund or a credit, but the freed seat can be assigned to another person. Growth during the cycle is billed right away: an organization that adds members or upgrades seats is charged a prorated amount immediately rather than at the start of the next billing cycle.